**`CommandHandler` public interface**

`CommandHandler` is a C++ class in the Windows Video SDK example of the Zoom plugin, part of Anthropic's knowledge-work-plugins repository. Its header includes `zoom_video_sdk_interface.h` and uses `USING_ZOOM_VIDEO_SDK_NAMESPACE`. It exposes `SendToAll`, `SendToUser`, `IsConnected`, `OnCommandReceived`, `OnConnectResult` and `SetMessageHandler`. The last of these accepts a callback of type `std::function<void(IZoomVideoSDKUser*, const std::wstring&)>`.

```cpp
bool SendToAll(const std::wstring& command);
bool SendToUser(IZoomVideoSDKUser* user, const std::wstring& command);
bool IsConnected() const { return m_connected; }
void OnCommandReceived(IZoomVideoSDKUser* sender, const zchar_t* command);
void OnConnectResult(bool success);
using MessageCallback = std::function<void(IZoomVideoSDKUser*, const std::wstring&)>;
void SetMessageHandler(MessageCallback callback) { m_callback = callback; }
```